Zoom Phone has APIs that update outbound calling countries or regions, and outbound calling exception rules, for an account, a site, a common area or a user; "Update site level outbound calling exception rule" is one of them. Other APIs create or update a blocked list, add, update or delete an account's inbound block rule, or mark a number as blocked for all extensions. The classic scopes reference of the Zoom plugin for Claude, in anthropics/knowledge-work-plugins, places both groups under the classic OAuth scope `phone:write:admin`.